Two colleagues at a marketing agency edit the same Claude Tag group on the same afternoon. One adds a tool, and a few minutes later the other sends a list she had prepared that morning. The first colleague then finds that his addition is gone.

This follows from how Update Bundle Plugins works in Anthropic's beta organization API for Claude Tag. The endpoint replaces the Plugins that a Bundle holds:

```
POST /v1/organizations/claude_tag/bundles/{bundle_id}/plugins
```

When two updates are made, the later of the two wins. The `plugin_ids` field replaces the whole list, so her later list, which lacked his Plugin, became the Bundle's list.

To restore it, he can read the current identifiers with a GET request to the same path, then send a new update whose `plugin_ids` contains those identifiers plus his Plugin, provided it is available to the organization.